**The `Switched to <fallback> because <model> is not available` message**

A Claude Code message beginning `Switched to <fallback> because <model> is not available` means that Google Cloud's Agent Platform (formerly Vertex AI) rejected the session's model as unavailable in your project or region, and Claude Code moved the session to another model so work can continue. Typical causes are an administrator disabling the model in Model Garden or the model not being served in your region. With a fallback model chain configured, your chosen fallback is used instead. Without one, some sessions, such as those on a pinned model, fail rather than switch.